A shared Terraform template at a translation agency starts every project with an organization ID and a named login. A new project will run its agents on Amazon Bedrock, and the developer needs to know which template lines survive.

For Claude Managed Agents on Amazon Bedrock, five arguments of the Anthropic Terraform provider aren't available: `organization_id`, `profile`, `api_key`, `auth_token` and `base_url`. The template's block is written for the Claude API:

```hcl
provider "anthropic" {
  organization_id = var.organization_id
  profile         = "research"
}
```

Both lines have to go. The Bedrock version uses the three required arguments instead:

```hcl
provider "anthropic" {
  platform       = "bedrock"
  aws_region     = "us-east-1"
  aws_account_id = "123456789012"
}
```

On this platform the provider signs requests with AWS credentials. To select a named set of them, the developer uses `aws_profile`; otherwise the default AWS credential provider chain supplies them. The credentials must belong to the account in `aws_account_id`, or the provider stops.